The Quinbook plugin for Claude is an MCP server. What it exposes is the quinbook API, the programming interface of the quinbook ticketing system. Through this server, quinbook operations reach Claude as tools, which the Claude marketplace listing divides into read tools and write tools.